Zoom OAuth error 4724 shows the text "Exception error message." The OAuth error reference in the Zoom plugin for Claude describes its cause as an invalid JWT (JSON Web Token) passed in the header. Two checks are recommended: verify that the JWT is correctly signed, and verify that the token passed in the header is valid.